The `notifications/tasks/created` notification, which tells a client that a task is ready for polling, can be lost in transit on a degraded connection. For that case the Model Context Protocol (MCP) proposal SEP-1686 (created 2025-10-20) advises clients to implement reasonable timeout behavior and fall back to the response of the original request. That response remains available because tasks augment a request instead of replacing it. SEP-1686 is preserved as a historical record of the experimental tasks feature shipped in the `2025-11-25` specification.